**What's a "role-based bundle" of Agent Skills? It came up in an architecture meeting and I nodded along.**

It's a group of Skills assembled for one organizational role, containing only the Skills relevant to that role's daily workflows. The goal is to keep each user's active Skill set focused; with too many Skills active, Claude might select the wrong one or miss a relevant one. A finance bundle might cover report generation, data validation and audit preparation. Sales would get CRM operations, pipeline reporting and proposal generation. Engineering would get code review, deployment workflows and incident response. A Skill that isn't part of a role's daily work stays out of that role's bundle.